**Length limit for MCP tool descriptions loaded through tool search**

Tool search is the route by which the model in Claude Code loads MCP tool descriptions that were not sent up front. Claude Code 2.1.295 (October 8, 2026) changed the point at which descriptions loaded this way are cut, from 2,048 characters to 16,384 characters. Descriptions sent up front have a separate limit, which Claude Code 2.1.296 (October 9, 2026) raised by default from 2,048 to 4,096 characters.